# Questions and answers on the analyzing-financial-statements skill

**How does the skill identify itself?**
Its SKILL.md file, part of Anthropic's claude-cookbooks repository, starts with frontmatter containing two fields. They are `name: analyzing-financial-statements` and `description: This skill calculates key financial ratios and metrics from financial statement data for investment analysis`.

**Which scripts does it list?**
There are two. All financial ratios are handled by `calculate_ratios.py`, described as the main calculation engine, while interpretation and benchmarking come from `interpret_ratios.py`.

**Can it measure a company's leverage?**
Yes. Debt-to-equity, interest coverage and debt service coverage make up its leverage ratios.

**What about efficiency?**
The efficiency ratios are asset turnover, inventory turnover and receivables turnover.

**What do the results contain?**
Five items are named: calculated ratios with values, industry benchmark comparisons, trend analysis, interpretation and insights, and an Excel report with formatted results. Benchmark comparisons are included when available, and trend analysis is included if multiple periods were provided.

**What happens when some figures are missing?**
The skill's best practices say to always validate data completeness before calculations. Missing values should then be handled appropriately, either by using industry averages or by excluding them.

**Does the skill give guidance on reading the numbers?**
Three more best practices cover this. Industry context should be considered when interpreting ratios, period comparisons should be included for trend analysis, and unusual or concerning ratios should be flagged.